**Keeping reasoning after Claude Mythos Preview**

To retain earlier reasoning when a conversation leaves Claude Mythos Preview, choose Claude Fable 5 or Claude Mythos 5; any other target, such as Claude Mythos 5.2, can't read those thinking blocks. Besides Mythos Preview, this pair takes blocks from one another, from Claude Opus 5, and from Claude Opus 4.8, Claude Sonnet 5, Claude Haiku 4.5, and older Opus, Sonnet, and Haiku models. Blocks from other models, for example Claude Fable 5.1, go unread on Fable 5 and Mythos 5.